Suppose an agent reviewing a marathon registration system decides, ten times in one afternoon, that another batch of helpers is needed. Aisling's per-batch ceiling is respected every time, and her API quota drains regardless.

Her code is adapted from Anthropic's orchestration mode example for the Claude API, a Python script in which `claude-opus-5-6` calls a Workflow tool to launch parallel subagents. There, `MAX_TOTAL_SUBTASKS` caps how many subtasks the model may queue in a single Workflow call, and `MAX_CONCURRENT` caps how many run at once. Neither counts across calls.

A harness for real workloads typically adds budget enforcement. It tracks the total number of subagents launched over the whole session and refuses to exceed a hard cap, so a runaway plan cannot exhaust the quota. Aisling builds this into her own harness by keeping one session-wide count and declining any launch that would pass the cap.